After trimming the list of permitted sites, a security reviewer named Luis notices that Claude can still search the web and call a connector. He suspects the restriction is broken. It is working as designed in Claude Desktop on Claude for Government, because the **Allowed network hosts** egress allowlist on the Config page has a defined scope.

It governs three kinds of outbound access. The first is shell commands and package installs in Cowork, the mode for longer tasks, which run in the sandbox virtual machine. The second is sandboxed shell commands in Code sessions on macOS and Linux. The third is the host-side web fetch tool in Chat and Cowork.

Web search is outside the list because it routes through the Claude for Government service. Connector traffic is outside it too. To stop searches, an administrator turns off the **Web search** tool instead.